**New here. If Claude Sonnet 5.6 won't accept a token budget for thinking, what knob makes it think harder or less hard from PHP?**

The knob is effort, which you set through the `outputConfig:` argument in the Anthropic PHP SDK. On Claude Sonnet 5.6, Claude Opus 5.6 and Claude Opus 5.5, thinking is always on and effort controls its depth; a thinking budget returns a 400 on these models.

Pay attention to the default. All three models run at `medium` effort when you don't specify one. Claude Opus 5 differs, defaulting to `high`. Code or examples written for Claude Opus 5 that never set effort therefore run at `medium` on the three newer models, so set the effort explicitly if you want `high`.